Three Azure identifiers are supplied to sign in before Claude Code Action runs on Microsoft Foundry: a client ID, a tenant ID and a subscription ID. The action's example workflow for Foundry with OIDC (OpenID Connect) reads each one from a secret, in a step placed earlier than the one that sets `use_foundry: "true"`. That step is named "Authenticate to Azure" and calls `azure/login@v2`.

```yaml
- name: Authenticate to Azure
  uses: azure/login@v2
  with:
    client-id: ${{ secrets.AZURE_CLIENT_ID }}
    tenant-id: ${{ secrets.AZURE_TENANT_ID }}
    subscription-id: ${{ secrets.AZURE_SUBSCRIPTION_ID }}
```